The trade-study-report skill in the Claude for Manufacturing plugin holds that an uneventful sensitivity analysis still gets reported. A result of "stable across the whole plausible range, no flip found" is not a wasted step, and it belongs in the trade-study memo with the same weight as a finding that the decision is fragile. In the skill's words, "The absence of sensitivity is itself the finding."